An identity team at a bank is writing a drift report for Claude Enterprise groups. They need to tell hand-made groups from those their identity provider pushes in, and their script has been guessing from naming patterns.

Group records from the Compliance API (`GET /v1/compliance/groups`) state the origin outright in `source_type`. The value `direct` marks a group created manually through claude.ai. The value `scim` marks one synced from an external identity provider through SCIM (System for Cross-domain Identity Management). Here is an excerpt of a record:

```json
{
  "id": "rbac_group_01P9qRsTuVwXyZa2BcDeFgHjK",
  "name": "Engineering",
  "source_type": "scim",
  "roles": ["rbac_role_01N2pQrS8tUvWxYz5AbCdEfGh"]
}
```

The `roles` array holds the IDs of roles assigned to the group. They match the IDs returned by List Compliance Roles (`GET /v1/compliance/organizations/{org_uuid}/roles`), so the report can join on them to print role names. Both calls require `read:compliance_org_data`.